**Covering a role that has no plugin yet**

Kenji manages facilities for a chain of gyms. He looked through the 11 role packages listed in Anthropic's knowledge-work-plugins README, including sales, legal and finance, and found none for his job.

That README gives two routes for creating plugins for roles and workflows it has not covered yet. One is to use the `cowork-plugin-management` plugin, which helps create new plugins or customize existing ones for an organization's specific tools and workflows. The other is to follow the structure that every plugin shares:

```
plugin-name/
├── .claude-plugin/plugin.json   # Manifest
├── .mcp.json                    # Tool connections
├── commands/                    # Slash commands you invoke explicitly
└── skills/                      # Domain knowledge Claude draws on automatically
```

If Kenji takes the second route, he writes these files himself. They are markdown and JSON, and they need no code, infrastructure or build steps.